A developer at a bicycle rental company wants to stop sorting customer messages by hand and plans to start building on Monday. She asks what to line up first.

Her project is ticket routing with Claude, meaning that Claude classifies each support ticket so it reaches the right queue. Four things need to be in place. The Anthropic SDK must be installed. She needs a credential for the Claude API. She needs access to the company's existing support ticketing system, and she should be familiar with how it works. Finally, she needs a sample set of historical support tickets for testing. For the rental company, that last item could be a batch of past messages about broken locks, late returns and refunds, pulled from the help desk.